To keep Claude off in a Slack workspace managed with the Anthropic Terraform provider, the configuration has to say so explicitly:

```terraform
resource "anthropic_beta_claude_tag_slack_workspace" "example_beta_claude_tag_slack_workspace" {
  id = "slws_01Hq8TzW5mKc2YbX7vNd4RfJ"
  settings = {
    enabled = false
  }
}
```

Leaving the line out, or deleting it later, makes Terraform clear whatever was stored so that the value is inherited. When no level sets it, Claude is on, which means a workspace that stored `false` can end up with Claude turned on. The attribute in question is `settings.enabled` of `anthropic_beta_claude_tag_slack_workspace`.